**Scheduled tasks that missed their run during a bootstrap outage**

Marcus manages a warehouse and has a scheduled task in Claude Desktop that summarizes stock levels every morning. He launched the app during a two-day outage of his company's settings service, got no summaries, and expects a pile of them once service returns.

The settings service is a bootstrap server, the HTTPS endpoint that returns each user's configuration. His device's own configuration points at that server and sets no complete connection to the inference provider. On Claude Desktop 3.6556.1 or later, when the server is unreachable at launch on such a device, scheduled tasks stay listed but don't run until the app gets its configuration from the server.

Once the configuration arrives, each task that missed a run runs once. Marcus gets one catch-up summary from that task, not one for each missed morning.